Giving one conversation web search and another code execution takes a separate model object for each when you use Claude for Foundation Models, the beta Swift package. Apple owns the `LanguageModelSession` type, so the package places its `serverTools` setting on `ClaudeLanguageModel`. Build one instance per tool set and pass the right one to each session.

```swift
let searchModel = ClaudeLanguageModel(name: .sonnet5, auth: auth, serverTools: [.webSearch(maxUses: 5)])
let codeModel = ClaudeLanguageModel(name: .sonnet5, auth: auth, serverTools: [.codeExecution])
```